**As far as I know, an API key is the only way to authenticate to Claude Platform. Has that changed?**

API keys are one of three credential options. Claude Platform offers API keys, interactive OAuth login, and Workload Identity Federation, usually shortened to WIF. The authentication overview on platform.claude.com lays out all three and says when to use each, so start there when choosing for a project. A separate WIF reference page covers the credential precedence order, the schema of the profile configuration file, and the layout of the configuration directory. If your setup was designed around API keys alone, OAuth login and WIF are the two alternatives to compare it with.